A clinical operations lead is evaluating a drafting tool for her team and asks what gets checked before an assembled protocol is declared finished.

For the clinical-trial-protocol skill in the anthropics/healthcare GitHub repository, the answer is the quality checklist in Step 5, the step that concatenates the protocol's section files. Before finalizing, the checklist requires verifying these points:

- All three section files exist and are readable.
- `protocol_complete.md` was created successfully.
- All 12 section headers are present.
- No content is truncated and no sections are missing.
- The metadata was updated correctly.
- The final summary displays all information.

The list also includes a reasonable file size and an appropriate line count. These checks concern the assembly of the document. The skill separately lists biostatistician review, clinical expert review and IRB approval among the requirements before study initiation.